**Q: I sent `subscriptions/listen` to an MCP server over HTTP. How can I tell it worked, and when does the connection end?**

Look at the first event. On the Model Context Protocol (MCP) Streamable HTTP transport, revision 2026-07-28, the server answers a `subscriptions/listen` POST with a Server-Sent Events (SSE) stream, and the first message on it is `notifications/subscriptions/acknowledged`. The change notifications you opted in to, such as `notifications/tools/list_changed`, follow as they occur.

The stream is long-lived. It stays open until one side ends it, and either the client or the server can do that. During quiet periods you may see SSE comment lines beginning with a colon, which servers are encouraged to send as keep-alives. Your client must ignore those lines.